**What the vendored `partial-json-parser` refuses to repair**

The vendored `partial-json-parser` in the Anthropic SDK for TypeScript (`@anthropic-ai/sdk`) does not repair text that is not truncated JSON, where truncated JSON means JSON that stops before it is complete. Two kinds of input are treated as not truncated. The first is an unknown word or character outside a string, and a backslash outside a string counts as such a character. The second is a closing bracket that does not match the innermost open one. This behavior is one of the local changes made to `parser.ts`.